**Q: How many check names can a failed External Storage verification report in the Claude API? Examples?**

The Claude API lists 36 values for the `check` field of `BetaExternalStorageFailedCheck`, the beta object that describes one failed verification check on a registered bucket. They include `already_registered`, `assume_role`, `bucket_empty`, `bucket_policy`, `default_encryption`, `kms_key_refused`, `lifecycle_rules`, `object_lock`, `ownership_enforced`, `public_access_block`, `region`, `replication` and `versioning`.

Several names begin with `trust_`, among them `trust_ingest_role`, `trust_read_role` and `trust_verify_role`. The 36 also include `other`, which marks a check that the API does not name. The count isn't fixed, because new names may be added.